# Checklist: moving a Slack workspace to a new Claude Tag environment and model

Use this list when you retire an environment that Claude Tag sessions run in. It relies on the Claude Tag API, which is in beta (header `experimental-claude-tag-2026-10-21`) and limited to Claude Enterprise organizations.

1. **Pick the destination.** `environment_id` accepts an active environment (`env_`) or a self-hosted runner pool (`ccpool_`). An archived environment returns `400`, and one that your organization doesn't have returns `404`. Separate rules cover a restricted pool.
2. **Pick the model.** Give a model ID or a model line such as `opus`, no longer than 128 characters, that your organization can use with Claude Tag. It becomes the default for running sessions as well as new ones.
3. **Call Update Slack Workspace.** The `settings` object is required here, as it is for Update Slack Channel; only Set Up Slack Channel treats it as optional. The ID below is a placeholder.

```json
{
  "settings": {
    "environment_id": "env_EXAMPLE",
    "model": "opus"
  }
}
```

4. **Find channels with their own values.** For both settings, the nearest level wins, so a channel that stores the old environment ignores the workspace change. Update it, or send `null` so that it inherits again. If no level sets an environment, the value is `null`, and a `null` model means the product's default model.
5. **Coordinate with other editors.** A change made while your request runs can cause a `409` conflict, which usually means that nothing was stored.
6. **Search for the old ID yourself.** The API validates the model and the environment only when they are written. After the old environment is archived, any channel that still stores its ID keeps returning it in responses.